Faster connection times for Model Context Protocol (MCP) servers are the outcome that Anthropic attributes to Claude.ai now making fewer round-trips while an MCP session is being set up. That cause and effect comes from a document whose status was still "Draft - needs comms review", stored in the anthropics/claude-ai-mcp repository as drafts/announcement-session-changes.md and titled "Reduced MCP session initialization overhead".